**How a collector authenticates direct telemetry from gateway sessions**

A collector that receives telemetry directly from Claude Code sessions, after a Claude apps gateway managed policy names it in `OTEL_EXPORTER_OTLP_ENDPOINT`, never gets the developer's gateway session token. Credentials for that collector have to be configured separately by the administrator. With Claude Code v2.1.265 or newer on developer machines, which direct export needs, they are supplied in that policy's `env` block through `OTEL_EXPORTER_OTLP_HEADERS`.